Marcus runs engineering at a logistics company and wants its Model Context Protocol (MCP) server listed under the company's web address instead of under one employee's code-hosting account.

Domain-based authentication on the official MCP Registry fits this goal, because the authentication method decides the namespace of the server's name. With this method, the name in `server.json` must have the form `com.example.*/*`, where `com.example` is the reverse-DNS form of the domain name. Reverse-DNS form lists the domain's parts in the opposite order, so `example.com` becomes `com.example`. A complete name of this kind is:

```text
io.modelcontextprotocol/everything
```

Marcus reverses his own domain in the same way and authenticates before publishing, for instance with DNS authentication, which relies on a DNS TXT record. The MCP Registry is currently in preview.